# Case study: two replies to "would caching make this Claude API call faster?"

A developer asks a colleague whether caching would shorten the wait in a feature built on the Claude API. Two possible replies show the difference between poor and sound latency work.

**The first reply** sets the question aside, proposes a full optimization effort and attaches a long list of every speed-up the colleague can think of. It does not indicate which items were ever measured. This reply fails three ways. It runs a whole procedure at someone who brought a single idea. It pads the list with entries that have no bearing on the developer's choice. It also hides what wasn't tried, since tested and untested entries look alike.

**The second reply** starts from caching. Once the developer agrees to the billed runs, the colleague times the current setup and the cached one in the same run, on one request shape, with the cache warm. Suppose the timing shows that most of the wait sits in a part of the task that caching can't reach. The reply gives that measurement as a number, so the developer sees why the idea has limited room on this workload. It labels the timing "quality not checked", because the project's eval (its test of answer quality) has not run. It then names only the few options that matter for the next decision and states plainly that they are untested.

For background, the second reply links Anthropic's cookbook on reducing latency, "Latency optimization on the Claude API": https://platform.claude.com/cookbook/latency-optimization-latency-optimization.